**What was on Grab's roadmap for the Merchant AI Assistant? Any MCP involvement?**

At the time of Anthropic's case study, Grab saw Claude as the long-term foundation for its merchant support ecosystem. The company planned to expand the capabilities of the Merchant AI Assistant, its Claude-powered advisor for merchant partners. It also planned to streamline development through standardized infrastructure, so that multiple engineering teams could contribute more efficiently. On MCP, the case study describes an exploratory stage: Grab was exploring MCPs for its backend infrastructure as a way to accelerate new feature implementation across teams.